The `vertex` extra of the `anthropic` Python package supplies `AnthropicVertex`, the client for Claude Models on Google Cloud (Google managed). Install it with `pip install -U "anthropic[vertex]"`. The client takes a project ID and a region, and `"global"` selects the global endpoint.

```python
from anthropic import AnthropicVertex

project_id = "MY_PROJECT_ID"
region = "global"

client = AnthropicVertex(project_id=project_id, region=region)

message = client.messages.create(
    model="claude-opus-5-6",
    max_tokens=1024,
    messages=[{"role": "user", "content": "Hey Claude!"}],
)
print(message)
```

Because this call names Claude Opus 5.6, the project needs data sharing turned on or zero data retention approved for that model. Without either, it returns a 403 error.